**Worked example: updating a shell script for version 2.17.0 of Anthropic's `ant` CLI**

A nightly script wraps the `ant` CLI and saves what each call prints. Version 2.17.0 (2026-12-07) changed where some of that output goes.

The original line captured only standard output, which used to include API errors:

```bash
ant messages create "$@" > result.txt
```

Starting with 2.17.0, API errors were printed on standard error (stderr), so `result.txt` no longer holds an error's JSON. The fix gives stderr its own file, and the error handling reads from there:

```bash
ant messages create "$@" > result.txt 2> error.txt
```

A second part of the script runs list commands with `--format yaml`. The release began printing lists as one YAML list in that format, so the parser should expect a single list containing the items.

To see which environment variables the CLI lists, the maintainer can run `ant --help` or open the man page, since 2.17.0 added them to both. The workspace listing step can also use the `user_profile_ids` filter, which arrived in this version.

The last part touches beta user profiles. That resource stopped sending a beta value by default and now has the generally available resource's fields plus `policy_attestations`. The call to the enrollment URL method can stay, because that method was kept. New options include `programs`, `enforcement_status`, `enforcement_actions`, a filter on enforcement status when listing profiles, and eligibility list methods to list, retrieve and download.